**What to gather before connecting Office to an AWS account**

Priya runs IT for a regional accounting firm. Her company already uses AWS, and she wants the staff's Excel and Word assistant to send its requests there. She wants to have everything ready before she starts.

The tool is the setup wizard in Anthropic's claude-for-msft-365-install plugin, started with `/claude-for-msft-365-install:setup`. It configures the Claude Office add-in to call an organization's own cloud instead of Anthropic's API. Its Bedrock path has three prerequisites:

1. The AWS account ID and a region with Claude model access, usually `us-east-1`.
2. The organization's Azure tenant ID, found in the Entra admin center or on the command line.
3. The `aws` CLI, configured against the target account.

The command for the tenant ID is:

```bash
az account show --query tenantId
```

The tenant ID matters because it forms part of the issuer address that AWS will trust: `login.microsoftonline.com/${TENANT_ID}/v2.0`.